Replies that reflect an old prompt or model have two listed causes in the Linear × Claude Managed Agents bridge from `anthropics/claude-quickstarts`. One is a `.env.local` file remaining from the cookbook version of the bridge. Bun loads `.env.local` over `.env`, so the file should be deleted. The other is a stale ID in `.env` that takes effect when `claude-lock.json` has no entry; removing those lines or running `ant apply agents environments` corrects it. This second case shows up as `from CLAUDE_AGENT_ID` in the startup line `Using agent ... (from ...)`.